**Q: Someone on a forum posted a screenshot of a company's help bot tricked into writing offensive text. What's that called, and how do I avoid it with Claude?**

It's called a jailbreak: a user exploits vulnerabilities in a model to make it generate inappropriate content. For a Claude customer support chatbot, mitigate jailbreaks with methods such as harmlessness screens and input validation. A harmlessness screen checks content for harm, and input validation checks what users submit. Both aim to prevent users from exploiting model vulnerabilities in this way.

Those two methods are examples rather than a complete list. Jailbreak mitigation is one of several steps for strengthening input and output guardrails, which together target misuse, out-of-scope queries and inappropriate responses in a deployed customer service chatbot.